**What Claude is told after a blocked action in Claude Code**

Trying a safer method, completing work unrelated to the blocked step, and only then stopping to ask the user: this is the course that Claude Code 2.1.268 asked Claude to take after a block. The improvement, dated September 10, 2026, also identified for Claude which rule had stopped the action. Both pieces were carried in the message sent to Claude on an auto mode denial.